Choosing a model for an employee-facing chat assistant is the job on a product manager's desk this quarter, and she is unsure how to tell the candidates apart. Newfront, an insurance platform, faced the same choice. According to Anthropic's case study, Newfront came to Claude while searching for an AI to help power its benefits chatbot. Its method was to compile a set of twenty critical customer questions that existing AI models struggled to answer. The questions covered three areas: specific benefit plans, insurance terminology and complex coverage scenarios. Because the set was built from cases where other models had already fallen short, it showed whether a new model could handle what they could not. Newfront then tested Claude against those twenty questions.